Deletion protection for a Claude Tag channel is controlled by the `deletion_protection` argument of `anthropic_beta_claude_tag_slack_channel`, a resource in the Anthropic Terraform provider. The Claude Tag API behind it is in beta and open to Claude Enterprise organizations only. Protection starts out on, and an imported channel gets the same default. As long as the value is `true`, Terraform fails at the plan stage for any action that would destroy the resource. Two ways of letting go of the channel stay available, because the argument doesn't block them: a `removed` block and `terraform state rm`.